**Slow, missing or forbidden: one reporting format**

Commands that an application runs for Claude's bash tool (`bash_20250124` on the Claude API) can go wrong in different ways. One may take too long, which the application describes as "Error: command did not finish within 30 seconds". Another may name a program that is absent, producing "bash: nonexistentcommand: command not found". A third may touch a protected path and yield "bash: /root/sensitive-file: Permission denied". In each case the text becomes the `content` of the `tool_result` block sent back to Claude, and that block carries `"is_error": true`.